**Gateway policy `code` settings and missing group spend from the Code tab**

The `code` key of a Claude apps gateway policy holds settings, such as `attributionProject`, for Claude Desktop's Code tab, and those settings apply there only when certain conditions are met. If a Code tab user's `spend.metered` audit events carry neither `billing_group` nor `billing_group_ignored`, verify those conditions for applying `code` settings in the Code tab. Note that spend from Cowork, Chat, and other Code tab sessions can be missing from a group's total. Logging spend by group needs Claude Code v2.1.327 or later on gateway replicas and developer machines.